An account executive at an IT services company loses whole afternoons to writing pitches and scope documents, walks into calls with thin notes on the prospect, and rarely reviews what was said afterward.

Blank Metal, an AI-native engineering firm, addresses all three stages with Claude Cowork, according to its Chief Revenue Officer, Elli Rader, in a customer Q&A with Anthropic. For paperwork, the firm uses Cowork to generate proposals and statements of work (SOWs). "What used to be a multi-hour drafting process is now a structured first draft in minutes," Rader said, so the output is a starting draft.

Ahead of calls, competitive research on prospects gets pulled together so that the team walks in prepared. After a call, the conversation is analyzed by a meeting processor skill, one of the reusable skills that the firm runs in Cowork.